The Verification Portal (portal.anthropic.com) profile determines how far the Compliance API reaches when you accept the terms for Enterprise Frontier Safeguards (EFS, beta) on Claude Models on Google Cloud (Anthropic managed). The API turns on and starts recording activity in your organization and in any other eligible organization linked to that profile. One linked after acceptance can get it as well. Parent relationships work differently: it doesn't spread from a Claude Console organization to its parent organization or to the other organizations under that parent.